**Q: Is there one setting that scales every cost the Claude apps gateway counts toward spend limits, so I don't have to write rates model by model?**

Use `pricing.multiplier`. The gateway's usage meter first chooses a rate for each request: a matching `pricing.overrides` row, a list price, or the unknown-model tier for IDs it can't place. Whichever rate applies, the meter then multiplies the amount by `pricing.multiplier`, so it scales your override rows as well as list prices.

The default is `1`, which leaves amounts unchanged. The setting requires a gateway server running Claude Code v2.1.227 or later. The resulting amounts are still USD estimates, so reconcile billing against your provider's usage reporting.